**I've read a Safety Case in our bucket and want to answer it. Do I edit the case's JSON file in place?**

No, a response is a new file in a different folder. With Enterprise Frontier Safeguards (EFS, in beta) customer-owned storage, Safety Case files sit in the bucket folder named after your Anthropic organization ID:

```
<organization ID>/review-cases/<id>.json
<organization ID>/review-responses/<case_id>.json
```

The first path holds a case, and the second holds the response to it. To respond, you need permission to create files under `review-responses/`. On Google Cloud, your own administrator grants that in IAM, because the setup file doesn't. Create access should be limited to `review-responses/`, which leaves `review-cases/` as a folder your team lists and reads.